# Design note: customer notifications in a Linked billing app

**Context.** Our app uses Linked billing (Claude Platform OAuth, beta) to bill Claude API requests to customers' organizations. The question is which messages our product must send and which can be left to Anthropic's emails.

**Linking.** Anthropic's linking email depends on the code exchange. It is triggered when our back end exchanges the code following the customer's approval. An approval whose code we never exchange sends nothing, and so does a repeat approval from a customer who is still linked. Approving again with different scopes swaps the old connection for a new one, leaves the customer linked, and also goes unannounced.

**Unlinking.** Just two endings email the customer's Admin and Billing members: the customer unlinking us, in a message that omits who did it, and our back end ending the connection through the API. An unlink by one of our Admins in the Console is not among them.

**Reliability.** Even the emailed cases can't be counted on. Anthropic guarantees neither sending nor delivery, and some organizations receive no emails whatsoever.

**Decisions.**

1. Our product shows its own linked confirmation after a successful code exchange and doesn't depend on email for it.
2. Every time we unlink a customer, we notify them ourselves, whether we used the API or the Console.
3. Support staff don't treat a missing email as proof that linking failed or that a connection is still active.